Grain, listed in the Claude marketplace as a tool that captures and transcribes meetings, also provides Claude with tools for deals and for coaching feedback. The three deal tools are:

```
list_all_deals
list_open_deals
fetch_deal
```

The two coaching tools are:

```
list_coaching_feedback
fetch_meeting_coaching_feedback
```

Each group pairs listing with a fetch tool.